**I want sandbox outbound networking to behave after the upgrade the way it did by default on 0.14.0. What do I put in the values? Self-hosted Claude Managed Agents on Kubernetes.**

Use `publicInternet`. Egress means outbound traffic from the sandboxes, and keeping the default of 0.14.0 and earlier takes three settings together:

- `egress.mode`, set to `publicInternet`
- `egress.clusterCIDRs`
- `egress.cmaServer`

Add them to every sandbox values file. Leaving the mode out is no longer an option: when you upgrade from 0.14.0 or earlier, `helm upgrade` requires `egress.mode` in each of those files. If you choose `gateway` instead, you also have to name your server's Services in the sandbox values file, or `helm upgrade` fails.